**PHP SDK: token passed in code, key in the environment. What gets sent?**

*Our servers export `ANTHROPIC_API_KEY` globally, but one service builds its Claude client with an auth token. Will the key tag along?*

Only the token goes out, provided you run Anthropic's PHP SDK release for Claude API version `2026-10-21`. Once you hand `Anthropic\Client` a single credential, it uses that one and doesn't read another from environment variables or from a profile saved on disk.

```php
// ANTHROPIC_API_KEY is set, but only $token is sent
$client = new Client(authToken: $token);
```

This is a behavior change. Earlier PHP releases sent the environment's key together with the token you passed, so check any code that depended on the key arriving implicitly.